**Can someone name concrete cases where the `ant` profile fails to route to a self-hosted Claude Managed Agents server? "It can go wrong" is too vague for our runbook.**

Two `ant` CLI behaviors are good examples. First, `ant beta:worker` commands ignore `--profile`, so passing `--profile cma-server` (the profile that `cma-server-admin login` writes) has no effect on them. Second, the other commands stop using the active profile once you run `ant auth logout`.

In either case, a terminal without `ANTHROPIC_BASE_URL` can send the request to `api.anthropic.com`, together with any key, secret, or other data inside it. For the runbook, have developers set the variable to the URL they logged in with, and repeat it in every new terminal used for the server:

```bash
export ANTHROPIC_BASE_URL=https://cma.example.com
```